**Directories to scan for Agent Skills**

The client-specific directory and the `.agents/skills/` directory are the two locations that an agent supporting Agent Skills should consider scanning within each scope. The client-specific one is the client's native location, and `.agents/skills/` serves cross-client interoperability. Across the project and user scopes, that makes four paths, where `<your-client>` stands for the client's own name:

```
<project>/.<your-client>/skills/
<project>/.agents/skills/
~/.<your-client>/skills/
~/.agents/skills/
```